**Choosing a route for a Claude Desktop configuration endpoint**

An administrator writing a per-user configuration service for Claude Desktop can mount it at any path, such as `/user/bootstrap`, because the app has no fixed route. The handler should expect an HTTP `GET` with a bearer token in the `Authorization` header, and an `If-None-Match` header once the app has a cached response. If the deployment authenticates through `bootstrapHeaders` or `bootstrapHeadersHelper` (request-headers mode), the configured headers determine what `Authorization` contains. The service is called a bootstrap server, and the key that tells Claude Desktop where to find it, path included, is `bootstrapUrl`.